**`.claude/settings.local.json` as a personal override in Claude Code**

`.claude/settings.local.json` holds project local settings, which apply to you in one project only and rank above the shared `.claude/settings.json`. Use it to override a team value for yourself. If the team enabled the tips under the spinner, add this to the local file in that project:

```json
{
  "spinnerTipsEnabled": false
}
```

Your Claude Code sessions there stop showing tips, and your teammates' sessions are unaffected.